**Our integration reads activities, chats, files, projects and sessions from the Compliance API. What test environment covers all of it, and is there a special way to switch the API on for a sandbox?**

You need two organizations under one parent: a Claude Enterprise sandbox organization and a Claude Console organization linked to it. Together they let you exercise every endpoint, using two kinds of key:

- An Admin API key, created in Claude Console, for the Activity Feed (the log of organization events).
- A Compliance Access Key, created in claude.ai, for the chat, file, project, and session endpoints.

Enablement has no sandbox variant. A test organization turns on the Compliance API through the same process as a production organization, and once the two are linked you create keys and start querying.